The Rate Limits API on Claude Platform provides endpoints that report rate limits. Reports exist at two levels, one being the organization and the other being workspaces. The report endpoints support filters. The Rate Limits API is grouped with the Admin API among Claude Platform's organization management features.